**What is the postmortem-report skill I keep seeing in the managed agent workshop repo, and when does it kick in?**

It is a skill file in the "Ship Your First Managed Agent" workshop sample, part of Anthropic's anthropics/cwc-workshops GitHub repository. A skill is a set of written instructions the agent follows for one kind of job, and this one sets out how the SRE (site reliability engineering) team of the workshop's fictional e-commerce stack writes a postmortem PDF. Its frontmatter says when it applies:

```yaml
name: postmortem-report
description: How the SRE team writes a postmortem PDF. Use this whenever asked for a postmortem, an incident report, a write-up to share, or a PDF of what happened.
```

The workshop itself is labelled a sample, not maintained and not accepting contributions.